A whole-prompt or prompt-prefix cache with an explicit key, as in the OpenAI API, was one caching design that SEP-1577 (Sampling With Tools, created 2025-09-30) raised for Model Context Protocol (MCP) sampling, the feature servers use to request model output from clients. It was an out-of-scope follow-up. In its favor, users would not need to think about where the shared prefix stops, and updating the cache would be implicitly supported, maybe even as a subtree. Against it, the design was possibly harder to implement and less efficient in storage.